A startup founder tried Anthropic's work agent during its early testing period and grew tired of approving routine things. He asks whether it is worth another look. Anthropic acknowledged the problem in Claude Duet, its proactive agent for work: during the research preview, it occasionally raised things that didn't need the user's attention, or asked too often for approval of routine tasks. Anthropic reported that the December 2026 release asked about a third less often before starting email, calendar, and document-related work. The company framed this as a balance, since too many messages or requests add noise to a workday and too few risk missing something important. When Claude Duet does need a decision, it includes a recommendation so that the founder can decide quickly.